Guessing between "oauth" and "slack", the author of a farmers' market stall planner stares at an empty type field while saving a vendor's Slack sign-in for her agent's tool server.

For an OAuth credential to an MCP server, a Claude Managed Agents vault uses the `auth` type `"mcp_oauth"`. In the Ruby SDK, under `client.beta`, the value is written when the credential is created and again when it is updated:

```ruby
credential = client.beta.vaults.credentials.create(
  vault.id,
  display_name: "Alice's Slack",
  auth: {
    type: "mcp_oauth",
    mcp_server_url: "https://mcp.slack.com/mcp",
    access_token: "xoxp-...",
    expires_at: "2026-04-15T00:00:00Z",
    refresh: refresh
  }
)

client.beta.vaults.credentials.update(
  credential.id,
  vault_id: vault.id,
  auth: {
    type: "mcp_oauth",
    access_token: "xoxp-new-...",
    expires_at: "2026-05-15T00:00:00Z",
    refresh: {refresh_token: "xoxe-1-new-..."}
  }
)
```

In the first call, `refresh` is a hash holding `token_endpoint`, `client_id`, `scope`, `refresh_token` and `token_endpoint_auth`. The vault referenced by `vault.id` is the container created earlier with `client.beta.vaults.create`.